# Troubleshooting the Box Connector in Claude Desktop

This entry covers Claude Desktop on third-party inference, where an admin has added Box's remote MCP server (`https://mcp.box.com`) as a managed MCP server in the Enterprise Admin Console.

## A user gets both `Box-macOS` and `Box-Windows`

Fleets with both operating systems have one Box entry for each, and per-group permission policies decide who receives which. The policy for the Windows users' group should select `Box-Windows`, while the policy for the Mac users' group should select `Box-macOS`. A person who belongs to neither group, or to both, gets both entries. Place that person in the one group that matches the operating system they use.

While editing the policies, confirm that each one also selects the other servers its group needs, not just the Box entry.

## The admin added Box, but a user is not connected

Saving the entry does not sign anyone in to Box. Every user performs the last step personally:

1. Open **Plugins** in Claude Desktop.
2. Look under **From your organization** for the Box entry and click **Add** next to it.
3. Sign in to Box in the browser.

## A device cannot reach Box

Review the network rules that apply to the device. The Box connector needs outbound HTTPS access to `mcp.box.com`, `account.box.com`, and `api.box.com`. Allowing only the MCP server's host, `mcp.box.com`, leaves two of the three required hosts uncovered.